Lucía builds internal tools and pays for Claude through an API key rather than a login. She recalls opening the Claude Code panel in VS Code and being shown a request to sign in first, which made her wonder whether her key had stopped working. Her colleague Ben, who is signed out, has the opposite puzzle: he now sees a chat for a moment before anything else.

One change in Claude Code 2.1.336 explains both. The VS Code panel now waits for Claude Code's sign-in check. For someone with an API key, like Lucía, the sign-in screen no longer shows first. For someone signed out, like Ben, the chat view shows until the check answers.

Ben should not read that first chat view as proof that he is signed in. It is what the panel displays while the check is pending.